Small tasks are best left to the session's own agent, while large ones may justify parallel helpers, because each helper agent consumes tokens. In Claude Managed Agents (beta), you mark that boundary by naming both kinds of task in the system prompt. The contract example has the agent read one or two contracts alone and fan out when there are more than a few. The work itself arrives in a `user.message` on an ordinarily created session, and that message may ask outright for the fan-out, called a workflow run. Amazon Bedrock doesn't provide workflow runs.